Planning web access for an agent team is easiest from the top down. Start with the sites the coordinator, the delegating agent in a Claude Managed Agents multiagent session (beta), is allowed to use, for example `docs.example`, `wiki.example` and `forum.example`. Then give each specialist on its roster a selection from that set, such as `docs.example` alone. Because layered allow-lists intersect, anything outside the coordinator's set would be unreachable anyway. The field holding each selection is the agent's `allowed_domains` for `web_search` and `web_fetch`.